Earlier than v2.1.332, Claude Code ended a tap-mode voice dictation recording after two minutes, or after 15 seconds without recognized words, and then submitted a transcript that had three or more words. Now, when a tap-mode recording stops by itself, the words wait in the prompt unsent. You either hit `Enter` to submit them or, provided they're unedited, resume the recording and dictate more. The terminal footer signals these waiting words with `dictation stopped` or `text kept · enter to send`.